**Worked example: a Tenant Restrictions allowlist that outgrows one header line**

An administrator on a Claude Enterprise plan uses Tenant Restrictions, the feature in which a network proxy injects a header listing the Claude organizations allowed on the corporate network. (Console organizations can use it as well.) At first only the company itself is allowed, so the header holds one UUID:

```
anthropic-allowed-org-ids: <your-org-uuid>
```

When a partner joins, its UUID follows a comma, with no space:

```
anthropic-allowed-org-ids: <org-uuid-1>,<org-uuid-2>
```

More partners are added until the list no longer fits on a single header line on the company's proxy platform. The administrator splits it over three lines. The suffix `;n=K` on the base header declares the total number of lines, so K is 3 here, and the continuation headers run from 1 to K-1:

```
anthropic-allowed-org-ids: <org-uuid>,<org-uuid>,...;n=3
anthropic-allowed-org-ids1: <org-uuid>,<org-uuid>,...
anthropic-allowed-org-ids2: <org-uuid>,<org-uuid>,...
```

Two limits apply: at most 10 header lines (K ≤ 10), and at most 500 organization UUIDs across all lines together.

All three declared headers must be present on each request, and the proxy is set to overwrite them every time instead of adding them only if absent.

Suppose `anthropic-allowed-org-ids2` is dropped while `;n=3` stays. Requests then fail with status 400 and the message "Malformed anthropic-allowed-org-ids headers". The same error results from an extra `anthropic-allowed-org-ids3` under `;n=3`, from an invalid `;n=K` value, or from a list that passes 500 UUIDs.